Finding vulnerabilities with language models had become straightforward to run in parallel, Anthropic concluded after working with security teams on their own code and on open source software. The slow part had moved downstream, to confirming which findings are real, ranking them and fixing them: verification, triage and patching. Anthropic called this its primary takeaway in the May 27, 2026 guide to working with Claude Opus, "Using LLMs to secure source code".